A newly hired rep at a packaging supplier has just been given access to the team's sales assistant. He covers different customers than the colleagues who sit beside him, and he wonders whether he has to describe his job and his tools before it becomes useful.

With the Salesforce in Claude plugin, which Anthropic released in beta, the first use is handled by a setup skill. When a seller uses the plugin for the first time, this skill identifies the seller's tools and connectors. It then creates a Claude Artifact tailored to two things: the seller's role and their book of business, meaning the set of accounts they are responsible for. For the new rep, the step that comes beforehand is access: an admin connects Salesforce, he signs in, and the setup skill runs when he first uses the plugin.